# Worked example: labelling a Claude Code session

Priya has spent a morning in one Claude Code session on a checkout bug and wants it clearly identified before she moves on.

She starts by asking what the session covered:

```text
/recap
```

Claude Code answers with a single-line summary of the session so far. This is the on-demand form. A separate automatic session recap appears after a user has been away.

Next she names the session:

```text
/rename checkout rounding bug
```

The new name shows on the prompt bar. Had she typed `/rename` with nothing after it, Claude Code would have generated a name from the conversation history. The command works in non-interactive mode (`-p`) too.

Earlier she had pasted a name that held nothing but invisible characters. Claude Code replaces control characters and most invisible characters in a name with spaces, and since nothing was left, it printed:

```text
That name is empty once invisible characters are removed. Usage: /rename <name>
```

Length is limited as well, with names capped at 200 characters.

Her last step concerns usage reports rather than the session name. The command `/project [id|address|clear] [--save]` sets the claude.ai Project for this session's usage reports. Priya checks its conditions first. It needs Claude Code v2.1.345 or later, and feature-flag fetching must not be turned off. It is offered on Enterprise plans, and whether a given organization has it depends on that organization's data and compliance setup. Her account meets these conditions, so she runs `/project` with her Project's ID as the argument.